A writing app has a dropdown that lets novelists change Claude models partway through a chat. Its developer keeps one history per model and deletes reasoning before each change, which has produced a tangle of syncing code.

None of that is needed with the Claude API. To switch, change the model ID and keep sending the whole conversation. Leave the thinking blocks in place and maintain a single history shared by every model.

This works because of preserved thinking, which determines which returned blocks a model can use on models such as Claude Fable 5.1 and Claude Opus 5.5. A block that the new model can't use is dropped for that request, without an error and without a charge. The API leaves the messages themselves unchanged. Deleting blocks in the app is what would lose the reasoning permanently, so the cleanup step should be removed.